**Q: I've always run one Claude Code session and waited for it to finish before starting the next task. How do heavy users get more done?**

They run several sessions at once. The Claude Code team at Anthropic calls this the biggest productivity unlock: 3–5 Claude sessions going in parallel, each in its own git worktree, so that every session works in isolation from the others. Worktree support is native to Claude Code. From the CLI, `claude --worktree` starts a session in an isolated worktree, and the Desktop app offers a worktree checkbox in its Code tab. You could have one session on a bug fix, another on a feature and a third on a refactor.